**Is there anything in the Zoom plugin for Claude that covers the Zoom Phone questions developers keep asking?**

Yes. The Zoom plugin is a partner-built Claude plugin in the anthropics/knowledge-work-plugins GitHub repository, and its phone skill carries a reference titled "Forum-Derived Top Questions (Phone)". The file is `partner-built/zoom-plugin/skills/phone/references/forum-top-questions.md`. It works as a checklist of the most common recent Developer Forum questions about Zoom Phone integrations. It opens with routing questions to ask first, then pairs common asks with answer patterns on topics such as Smart Embed failures, the `call_logs` to `call_history` migration, recording download errors, webhooks, call correlation and pagination.